A chess coaching site sends a long opening guide to Claude with each move a student submits. Blitz players reply within seconds, and their calls stay cheap for whole sessions. Students in slow games think for twenty minutes per move, and their calls keep getting processed in full.

The difference comes from the lifetime of the prompt cache, where Claude Platform keeps a reusable prompt prefix. By default the cache lasts 5 minutes, and it is refreshed at no additional cost each time the cached content is used. Quick replies keep renewing the entry, while a twenty-minute pause lets it expire. When 5 minutes is too short, a 1-hour cache duration is available at additional cost: 1-hour writes are priced at 2 times the base input price, compared with 1.25 times for 5-minute writes. The developer can keep the default for fast games and weigh the longer duration for slow ones.